An engineer at a wedding planning app has drafted a migration plan for the access-record checker: new progress file, new cron entry, and a rollout timed to the day the log changes format. None of that is needed.

Upgrading `axt-verify`, Anthropic's open-source verifier for the Access Transparency transparency log (beta), means installing it the same way as before, with Go 1.27 or newer:

```bash
go install github.com/anthropics/axt-verify/cmd/axt-verify@latest
```

The `--org` value (the organization UUID), the `--state` file (the saved checkpoint and progress) and the schedule all stay as they are.

Timing the rollout is unnecessary too. A leaf version is the field layout of a log entry, and a newer release still rebuilds the earlier versions. Installed before the log starts writing the new version, it verifies the log exactly as the old release did.